Customer-managed encryption keys (CMEK) change admin analytics for skills and connectors on Claude Enterprise. The analytics don't include usage in chat, including chat in the unified Claude experience, which brings chat and Cowork together. They hide the names of custom connectors and replace the names of custom skills and custom plugins with a placeholder. The changes apply in the claude.ai analytics dashboard and through the Claude Enterprise Analytics API.